**Users ask for "refunds," yet tool search never surfaces our `reverse_txn` tool. What now?**

*Its description just says "Reverses txn." Claude API with the built-in tool search tool.*

The word your users say appears nowhere in that definition. Tool search works from names, descriptions, argument names and argument descriptions, so make the name and description clear and descriptive, and put in keywords that match how users describe the task:

```json
{
  "name": "refund_payment",
  "description": "Refund a customer payment by reversing the transaction",
  "input_schema": { "type": "object" },
  "defer_loading": true
}
```

After the change, monitor which tools Claude discovers; they are listed in the `tool_references` of each search result. A tool that should turn up for a request but doesn't is a sign that its description needs refining.